Two developers at an amateur-astronomy app disagree. Their prompt opens with tonight's cloud forecast, which updates constantly, and continues with a large star catalogue. One wants to tag more blocks as reusable, and the other wants to rearrange the prompt.

The second developer is right, because ordering matters more than markers in Claude API prompt caching. A `cache_control` marker only sets a breakpoint, the end of a prefix whose exact bytes form the cache key. Every marker placed after the forecast includes the forecast in its key, so each update invalidates all of them, however many there are.

With the catalogue first and the forecast at the end, a marker on the catalogue's last block has a stable prefix to match. A correctly ordered prompt gets most caching for free, whereas no quantity of markers can fix a prompt whose ordering is wrong.